**`claude_code_security_vulnerability_updated`**

The `claude_code_security_vulnerability_updated` activity in the Compliance API feed, `GET /v1/compliance/activities`, records that a Claude Code Security vulnerability finding was dismissed, restored, marked fixed, or reopened. It carries `scan_id` and an `action` of `"dismissed"`, `"fixed"`, `"restored"`, `"unfixed"` or `"unspecified"`. The optional `dismissal_reason` field holds the categorized dismissal reason and is only set when the finding was dismissed.